To fill the `environmentID` argument of a Claude Managed Agents session in PHP, a developer needs an `env_...` identifier. When the environment must be provisioned programmatically, that identifier is read from `$environment->id` after a create call that supplies a name and a nested configuration array. The Anthropic PHP SDK method for the job is `$client->beta->environments->create`.

```php
$environment = $client->beta->environments->create(
    name: 'my-dev-env',
    config: [
        'type' => 'cloud',
        'networking' => [
            'type' => 'limited',
            'allow_package_managers' => true,
            'allow_mcp_servers' => true,
        ],
    ],
);
$environmentId = $environment->id; // starts with env_
```